A vineyard's irrigation assistant, built on Claude Managed Agents, jotted the sensor gateway's API key into its notes in March. The note has been edited many times since, but the old snapshot still shows the key.

Those notes live in a memory store (public beta, header `agent-memory-2026-07-22`), where every change to a memory leaves an immutable memory version. Redaction is the tool for scrubbing content out of one such historical version. It is meant for leaked secrets, PII and user-deletion requests, and it addresses the version by its version ID. In the Python SDK:

```python
client.beta.memory_stores.memory_versions.redact(version_id, memory_store_id=store.id)
```

When a secret has been written, delete the memory and redact each affected version. Credentials, API keys and tokens should never go into a memory store, because memories are returned verbatim into later sessions. Vault `environment_variable` credentials are the place for them.